# Design note: conditions that change Claude Code sandbox behavior

The same `sandbox` block in Claude Code's settings can produce different results from one machine to the next. Four conditions deserve attention when a team shares a configuration.

**Startup failure.** `sandbox.failIfUnavailable` governs a sandbox that can't start. Left unset or `false`, it allows Claude Code to fall back to running commands unsandboxed. That fallback doesn't hold on native Windows in strict sandbox mode, the mode that disables retries outside the sandbox. There, Claude Code refuses PowerShell commands, with some excluded commands as the exception.

**Late failure.** With the key at `true`, the exit-on-error behavior is tied to the startup check for platform support and dependencies. A sandbox can pass that check and afterward fail to initialize. The session then stays up, and each sandboxed command is refused.

**The scrub variable.** `CLAUDE_CODE_SUBPROCESS_ENV_SCRUB` affects two settings:

- `sandbox.autoAllowBashIfSandboxed`, a Boolean accepted in any settings file, lets most sandboxed Bash commands run without a permission prompt when it is `true`. This is auto-allow mode, and it never extends to commands that can't run in the sandbox, which use the regular permission flow. The variable turns auto-allow off.
- `sandbox.excludedCommands` lists commands that run outside the sandbox. On Linux and WSL2, Claude Code ignores all of it while the variable is set to `1`.

**The file that holds an exclusion.** User, project, local, and managed settings can each contribute `excludedCommands` entries, and Claude Code joins them into one list. When certain managed or `--settings` keys are set, though, entries from `.claude/settings.json` and `.claude/settings.local.json` don't count. An exclusion committed to a repository may therefore work for one developer and be ignored on a colleague's managed machine.